**Deciding where work lands before it starts**

A brewery supplier is building a tool that uploads ingredient spec sheets and submits batches of requests to the Claude API to summarize them. The developer plans to run everything in the staging workspace first, then have production pick up the same uploaded files and finished batches.

That plan conflicts with how a Claude Console organization works. A workspace is a subdivision of the organization, such as one per team or environment. Each request to Claude runs in exactly one workspace, and the files and batches that the request creates stay in that workspace.

Staging uploads and staging batches therefore remain in staging. To have the spec sheets and batches in production, the developer sends the requests that create them in the production workspace.